When a Zoom meeting is live and an automation needs to end it, the request goes to the meeting's status path rather than being a deletion. The meeting-automation guide of the partner-built Zoom plugin for Claude, in anthropics/knowledge-work-plugins, sends the body `{ action: 'end' }` with an HTTP PUT to `https://api.zoom.us/v2/meetings/{meetingId}/status`, authorized by a Bearer access token. DELETE is the method the guide uses for deleting meetings, not for ending live ones. Its JavaScript version of the call is named `endMeeting`.

```javascript
// End a live meeting
async function endMeeting(meetingId) {
  await axios.put(
    `https://api.zoom.us/v2/meetings/${meetingId}/status`,
    { action: 'end' },
    { headers: { 'Authorization': `Bearer ${accessToken}` }}
  );
}
```